**Q: A coworker told me the RAG part of Claude Academy's API course only deals with embeddings. True?**

Embeddings are just one of its topics. The "RAG and Agentic Search" module of the Claude Academy course "Building with the Claude API" has seven lessons. It begins with Introducing Retrieval Augmented Generation, which is what RAG stands for, followed by Text chunking strategies and Text embeddings. The full RAG flow and Implementing the RAG flow come next. The last two lessons are BM25 lexical search and A Multi-Index RAG pipeline, so lexical search is taught alongside embeddings. In the course order, this module follows Tool use with Claude and precedes Features of Claude.